**Q: Writing team conventions for our Claude API integration. What rule should I give people for picking between automatic and manual prompt caching?**

Make automatic caching the default and treat manual caching as the exception. Automatic caching is the recommended option: a developer passes `cache_control={"type": "ephemeral"}` as a top-level argument of `client.messages.create` in the Python SDK, the last cacheable block is cached, and nobody has to annotate content blocks one at a time.

Manual caching is for cases that need fine-grained control over specific content blocks. There, the same `cache_control` object is added to the chosen block:

```python
system=[{
    "type": "text",
    "text": "You are an expert on this large document...",
    "cache_control": {"type": "ephemeral"},
}]
```

A workable rule for your conventions: use the top-level argument unless you can name the particular block that must carry the marker.